Two days before planning, Devon and his lead engineer are arguing over whether email reminders must be in the first version of their invoice-export tool for freelancers. Devon thinks customers would love them, while the engineer thinks they can wait.

Anthropic's product-management plugin includes a write-spec skill for drafting product requirements documents, and it offers one question for this dispute: "If we cut this, does the feature still solve the core problem?" If the answer is no, the requirement is P0, the Must-Have tier that the feature cannot ship without.

Applied here, the question separates the two items quickly. Without the export itself, freelancers still cannot get their invoices out, so the export is P0. Without reminders, the export still works, so reminders fail the test for P0. Since P0 items represent the minimum viable version of the feature, reminders belong in a lower tier.